**Do I need to construct a second `Anthropic()` client in Python if only one call needs extra middleware?**

No. Call `with_middleware()` on the existing client and chain the request onto it. Suppose the client has a logging middleware and one request should also be timed, where `logging_middleware` and `timing_middleware` are middleware functions you have written:

```python
client = Anthropic(middleware=[logging_middleware])

message = client.with_middleware(timing_middleware).messages.create(
    model="claude-opus-5-6",
    max_tokens=1024,
    messages=[{"role": "user", "content": "Hello, Claude"}],
)
```

This request runs both the logging and the timing middleware. The client itself is unchanged, so other requests sent through `client` run only the logging middleware. `with_middleware()` returns a copy that shares the client's HTTP client, so don't close the copy.